Limiting what an unattended Claude Code run can touch comes down to three choices: which repositories it gets, what network access and variables its environment supplies, and which connectors are included. Keep every one of them as narrow as the job requires. Together, these settings determine what a Claude Code cloud scheduled task (a research preview feature once called a routine) is able to reach when it runs.